Anthropic-managed storage is what the default "Anthropic managed" option uses, and it rules a workspace out of Enterprise Frontier Safeguards (EFS), the beta Zero Data Retention offering for eligible organizations. The reason is that Anthropic stores encrypted copies of the prompts and responses from such a workspace, whereas under EFS Anthropic doesn't retain them. To be on EFS, the organization has to provide a bucket of its own, located in its own cloud account.